`/sp-sales-drop` is one of three slash commands in the Amazon Selling Partner plugin, which connects an Amazon Seller Central account to Claude and is currently in beta. The plugin's Claude marketplace page says that the command diagnoses why a seller's Amazon sales dropped and gives the seller safe next steps.